**Showing leadership what Claude Enterprise delivers**

Leadership gets a fuller picture of Claude's impact when numbers arrive together with concrete examples. An administrator can ask team leads for brief case studies that show real results, then present them next to the quantitative data. Stakeholders also need updates on a predictable schedule, for instance a business review every quarter. Pairing data with examples and setting a reporting cadence both belong to Measuring Impact, part of Phase 4 (Scaling Adoption) in a Claude Enterprise deployment.